**Archiving while runs are still open**

Before you archive a session in Claude Managed Agents (beta), expect two effects on its workflow runs, the executions of multi-agent programs the agent wrote. First, they end, whether working or paused. Second, no turn follows in which the agent reads the outcome, and the same holds after a termination. The end event looks just like the one for a run the agent stopped, and these two causes should not be taken as the full list. In both cases `result` is `{"type": "stopped"}`.